**Q: What does "effort" do on Claude models, and what value do I begin with? Total beginner here.**

Effort is a parameter that trades intelligence for speed and cost. It lets you shift that balance while staying on the same model. Several Claude models support it, which means you should check that yours is among them.

For a starting value, use the recommended effort level for your model. Then run your evals (tests built from your own use case) and adjust the level according to what they show.

Try this before you reach for a different model. Tuning effort often works better than switching models, so when the mix of quality, speed, and cost feels wrong, effort is a good first thing to change.